**No result yet doesn't mean the call is still wanted**

A replayed tool call without a result looks pending, yet its caller may be gone. In Claude Managed Agents, the async tools setting covers subagents too, and their waiting calls reach the session stream. If a subagent's thread terminates and the client later reconnects and works through the history, it can launch that subagent's leftover call. Checking only for existing results, as the Python reference client does, misses the case. To discard these calls, keep track of `session.thread_status_terminated` events as well.